**Customer encryption key in Enterprise Frontier Safeguards**

A customer key is an optional part of an Enterprise Frontier Safeguards (EFS) setup on Claude Platform, where a platform company serves a customer that holds its own Amazon S3 or Google Cloud Storage bucket. The platform can link a workspace to that customer with or without one. This key is not the bucket's key: the two are separate. Its coverage starts when it takes effect, so data written before that point is not protected by it.